**Troubleshooting: bracketed messages from a lead-and-helpers run**

These entries cover the Python agent team in the Claude Cookbook notebook on multi-agent teams under latency pressure and budgets, where a lead agent delegates to helper agents over the Messages API.

**The answer begins with `[helper2 hit max_tokens; answer truncated]`.** The response stopped with `stop_reason` equal to `max_tokens`. The agent loop, `run_agent`, treats any stop reason other than `tool_use`, or any response without `tool_use` blocks, as the end of the agent's work, and it labels a cut-off so that the run is not mistaken for a quick one.

**A report reads `[helper1 crashed: ...]`.** The helper raised an exception. Its status becomes "crashed" and the crash text goes to the lead as its final report, while the rest of the team keeps going. The lead has no `report_to` target, so an exception in the lead is re-raised to the caller.

**The text says `stopped after max_turns=40`.** The agent used up its turns without finishing. Forty is the default in `run_agent`; helpers spawned by `run_team` are given `max_turns=15`.

**A tool result says "no messages yet (waited 90s)".** The `wait_for_message` tool blocks for at most 90 seconds and then returns this text. Nothing arrived in that window.

**`send_message` reports "not running".** The result lists the recipients that received the message and, separately, those that were not running. A finished agent reads nothing.

**A helper kept working after it seemed done.** This is intended. On `end_turn`, a helper empties its inbox first; if the lead sent a redirect or follow-up in the meantime, those messages become a new user message and the loop continues. Only when it finishes is its final text posted to the lead, headed "(final report)".